**Why am I getting downloads in place of previews for some artifacts in the full hill-climbing report? One is a tiny Word doc, the other is a plain image.**

Two separate rules in the full `/claude-api hillclimb` viewer lead to downloads. The first depends on type: kinds the viewer doesn't render, meaning `file` attachments such as docx or pptx, appear as a download chip, which explains the Word document. The second depends on size. Files under about 2 MB are inlined into `report.html`, and larger ones stay as download links so the report doesn't balloon. Since `image` attachments normally render inline, check whether yours exceeds that limit.